One to two weeks is the usual wait for a refund when someone moves a personal Claude account to a Team or Enterprise organization after paying for Pro, Max, or Ultra through the Google Play Store. Anthropic sends Google Play a request to end the subscription and pay back the unused portion. It falls to the user to confirm the result in Google Play, and a plan that is still running has to be canceled there.